Connect tokens and certificate authorities (CAs) can exist in multiples on a single Claude Enterprise MCP tunnel. Because the tunnel holds more than one of each, an old credential and its successor can overlap during a rotation. Use that overlap: get the new token or CA deployed, and only afterward have an Owner (Owner or Primary Owner) revoke the previous one from its three-dot menu on the tunnel's page.